When a Managed Agents agent needs one permission policy across its toolset plus adjustments for specific tools, C# code supplies both in a single object. The shared policy, such as `auto`, goes in `DefaultConfig`. Per-tool entries, such as one that disables web search, go in `Configs`.

```csharp
var toolset = new BetaManagedAgentsAgentToolset20260401Params
{
    DefaultConfig = new() { PermissionPolicy = new BetaManagedAgentsAutoPolicy() },
    Configs = [new BetaManagedAgentsWebSearchToolConfigParams { Enabled = false }],
};
```

In the Anthropic SDK's beta types, this agent toolset is called `BetaManagedAgentsAgentToolset20260401Params`.